# One switch for an hour-long cache on all Claude Code requests

To ask for a one-hour prompt cache on your main conversation and on outside requests such as subagents and workflows at once, a single environment variable is enough. It replaces only the default lifetimes, so more specific choices still hold. With `subagentPromptCacheTtl` at `5m`, for instance, subagents stay at five minutes. A bucket's environment variable, a subagent's `cacheTtl`, and `FORCE_PROMPT_CACHING_5M=1` likewise come first. The variable is this one:

```bash
ENABLE_PROMPT_CACHING_1H=1 claude
```